To combine task budgets with automatic summarizing of a long conversation in the Claude API, send the conversation without `thread`. Message threads clash with this pairing: a thread compacted through the beta `compact_20260112` edit restarts from a create request that contains the summary's `compaction` block, and the API won't store a create request whose block has a value in `encrypted_content`, although it still serves it. That value might appear when the task budgets beta header, `task-budgets-2026-03-13`, is sent, so the header should stay off compacting threads.